You have issued a server certificate from your own certificate authority (CA) for an MCP tunnel in Claude Enterprise, and you wonder whether it needs a check, since the CA was accepted earlier. It does. A CA can be accepted and still fall short of one of the certificate requirements, so acceptance alone leaves the question open. Checking each server certificate issued from that CA is the recommended follow-up to a successful upload.